A revenue operations lead at a small software company has automated reports that work well, but a problem account only shows up when someone remembers to run one. She wants to know how another team planned to close that gap.

OpusClip, the AI video clipping platform, described that shift in its Claude Code customer case study. Its B2B revenue team builds go-to-market workflows with Claude Code. Those workflows were on-demand: a rep typed a slash command such as `/renewal-analysis` or `/morning-brief`, or the team waited for its weekly revenue report. OpusClip said its next step was to move to proactive workflows, meaning agents that flag risks and surface insights continuously rather than waiting for a slash command or a scheduled report. This was a stated plan that the team was working toward, not a finished system.